`claude-haiku-4-5-20251001` (Claude Haiku 4.5) is cautious about consulting the advisor tool, a beta feature on Claude Platform that lets a faster executor model ask a higher-intelligence advisor model for guidance mid-generation. As an executor, Haiku 4.5 applies the default advisor guidance conservatively. The result depends on the workload. For research and lookup work, its call rate stays appropriately low. For coding work, the same restraint gives up quality, because an early consult on coding tasks is reliably worth what it costs.